Raw brand materials can be turned into structured, enforceable voice guidelines that a language model can use, complete with confidence scores and open questions for the team. Tribe AI built a Claude Cowork plugin for this kind of work, called Brand Voice, which appears among the partner-built plugins in the anthropics/knowledge-work-plugins repository on GitHub. Within that plugin, the skill that writes the guidelines is named guideline-generation.